**If the Learning Commons Knowledge Graph is connected, is querying it optional for the `k12-check-for-understanding` skill? I figured Claude could skip it for a familiar standard.**

It isn't optional. The Learning Commons Knowledge Graph connector gives Claude access to academic standards and the progressions beneath them. In Step 2 (Ground in the standard) of `k12-check-for-understanding`, when the Knowledge Graph is connected, Claude is told to follow `references/learning-commons-kg.md` and call the tools before designing anything. The skill treats not calling them when connected as a critical failure. Working from the standard as Claude knows it is the path for when the tools are not connected.